**Q: When I fetch one entry from a Managed Agents memory store with `ant`, the text comes back without any extra flag, correct?**

Correct. Retrieve defaults to `--view full`, so the `content` field is populated. Anthropic's "Agents that remember" workshop says to take a `memory_id` or `memory_version_id` from the output of the matching `list` command and pass it along with the store's ID, held here in `$MEM`. A single memory entry is fetched through `beta:memory-stores:memories`, and a single version from the edit history is fetched through `beta:memory-stores:memory-versions`:

```bash
ant beta:memory-stores:memories retrieve \
  --memory-store-id "$MEM" --memory-id <mem_...>

ant beta:memory-stores:memory-versions retrieve \
  --memory-store-id "$MEM" --memory-version-id <memver_...>
```